**Decision Guide: What Happens When You Invoke `/law-student:cold-start-interview`**

The cold-start-interview skill sets up the law-student plugin in Anthropic's claude-for-legal repository. What it does on a given run depends on the flag you pass and on the state of the profile file at `~/.claude/plugins/config/claude-for-legal/law-student/CLAUDE.md`.

**Choose the invocation first.** The skill is intended for a fresh install, for requests such as "set up" or "get started", and for checking connectors again. Two optional flags appear in its argument hint:

```
/law-student:cold-start-interview
/law-student:cold-start-interview --redo
/law-student:cold-start-interview --check-integrations
```

**If you only added or removed an MCP connector,** use `--check-integrations`. It repeats just the integration-availability check from Part 0 of the interview and refreshes the `## Available integrations` section. Your role and the rest of the profile stay as they are.

**Otherwise, the profile file decides:**

| State of the file | What the skill does |
|---|---|
| It does not exist | Starts the interview |
| It contains `<!-- SETUP PAUSED AT: -->` | Greets the student and offers to resume from that section |
| It has `[PLACEHOLDER]` markers and no pause comment | Treats the template as never completed and offers to start fresh or resume where the placeholders begin |
| It is populated, with no placeholders and no pause comment | Skips setup unless `--redo` is given |

**If your profile sits in the old location,** you do not have to move it yourself. A populated profile, meaning one free of `[PLACEHOLDER]` markers, found at `~/.claude/plugins/cache/claude-for-legal/law-student/*/CLAUDE.md` but absent from the config path is copied to the config path, and the skill tells you what was migrated.